**Validation pass rate in Agent Skills**

Validation pass rate is the fraction of queries in the validation set that passed, the validation set being the eval queries held back to check whether an Agent Skill's `description` generalizes. It is the measure for selecting the best iteration once the optimization loop ends. The winner may not be the last description produced: an earlier iteration can score higher than later ones that overfit to the train set, the queries used to guide revisions.